**Q: Our pipeline edits the plugin list on a Claude Tag Bundle. Does that leave a trace anywhere, or do the changes happen silently?**

It leaves a trace. A change to a Bundle's plugins records an event in the Claude Tag Activity Feed. To learn which event a plugin change records, look it up in the Claude Tag Activity Feed events reference.

That record is relevant because a Claude Tag Bundle gives Claude tools in the Slack channels and workspaces it's attached to, and its plugin list affects what runs there. Added plugins run their hooks and MCP servers in sessions that use the Bundle, and an update removes every plugin left out of the list. The Claude Tag API, which your pipeline calls for these updates, is in beta and available only to Claude Enterprise organizations.